**Q: What information does a single to-do entry carry in the tracker that the employment-legal international-expansion skill creates?**

Each entry under `open_items` has eight fields. The template in the international-expansion skill, from the employment-legal plugin in Anthropic's claude-for-legal repository, shows this shape:

```yaml
open_items:
  - id: 1
    category: [structure / tax / finance / hr / outside-counsel / compliance]
    item: "[what needs to happen]"
    owner: "[function or person]"
    status: [open / in-progress / done / blocked]
    due: [ISO date or null]
    questions:
      - "[specific question drafted in Steps 2-4]"
    notes: ""
```

`item` describes what needs to happen, and `owner` names a function or a person. `due` can be an ISO date or null. `questions` is a list holding the specific questions drafted in Steps 2-4 of the skill's workflow, and `notes` starts as an empty string in the template.